Marta loops over every Plugin ID in her company's Claude Enterprise inventory and asks the Claude API who each one is shared with. Most calls succeed, but a handful come back 404 even though those Plugins clearly exist and people use them.

One documented cause is ownership. The List Plugin Shares endpoint, `GET /v1/organizations/plugins/{plugin_id}/shares`, covers member-owned Plugins, whose owners give shares to the organization, an RBAC Group, or one member. An organization-owned Plugin has installation settings instead of shares, so this path returns 404 for one.

Marta should check whether the failing IDs belong to organization-owned Plugins and skip the shares call for those. A 404 from this endpoint does not prove the Plugin is missing. If her requests also pass the `organization_id` query parameter, an organization her key may not read returns a 404 as well.